**I just cloned Anthropic's anthropics/commerce-agents repository. There's a shopping agent and a merchant agent, so what is the third thing, `commerce-common`, for?**

`commerce-common`, imported as `commerce_common`, is the shared layer underneath both agents. It holds the mechanisms that the shopping agent (embedded in a business's app for customers) and the merchant agent (used by staff to run the back office) both build on, organized as one module per mechanism. The role packages, `shopping_agent` and `merchant_agent`, add their own types, prompts, tool contracts and gates on top of it. The runtimes then import both layers: the common package and the role packages. A mechanism such as fencing or memory therefore lives in `commerce_common`, while the prompts and tool contracts for a given role belong to that role's package.